**The `slack` block in `anthropic_beta_claude_tag_slack_channels`**

`items.slack` is a read-only block in the `anthropic_beta_claude_tag_slack_channels` data source of the Anthropic Terraform provider, which is in public beta. It holds Slack's own identifiers for each channel returned, in two String attributes. `channel_id` identifies the channel and starts with `C` or `G`, such as `C0456EFGH`. `workspace_id` identifies the workspace the channel is in and starts with `T`, such as `T0123ABCD`.

```hcl
data "anthropic_beta_claude_tag_slack_channels" "example" {
  slack_workspace_id = "T0123ABCD"
}

output "slack_channel_id" {
  value = data.anthropic_beta_claude_tag_slack_channels.example.items[0].slack.channel_id
}
```